A corporate development analyst has just added Anthropic's Financial Services marketplace to Claude and sees several plugins listed. He mostly needs valuation work, plus some deal documents later in the quarter, and he can't tell where to begin.

He should add the financial analysis plugin first. It is the core plugin of Anthropic's financial services plugins, and it handles the modeling he needs: comparable company analyses, DCF (discounted cash flow) models, LBO (leveraged buyout) models and 3-statement financials. The order matters because this plugin provides the shared tools that all the other financial services plugins use. It also includes all the shared MCP connectors, which link Claude to financial data providers. On the Plugins page he selects financial analysis, then Add. Add-ons such as investment banking come afterward, since they build on the core.